Vim bindings for text input were added to Claude Code, Anthropic's agentic coding tool for the terminal, in version 0.2.34. They were enabled with either /vim or /config. Related keyboard changes followed in later versions: 0.2.61 allowed menus to be navigated with vim-style keys (j/k), and 0.2.105 added word movement keybindings for Vim.